**Q: What happens to a prompt that I submit at the very moment my Claude Code session is going to the background? I remember those carrying on invisibly.**

That memory describes versions before Claude Code v2.1.296. With that release, a prompt or `!` shell command entered as the session moves to the background began to be stopped or left unsent, with its text kept in prompt history.

The older behavior had three problems. The response or command kept running where you could no longer see it. A prompt sent right after `←`, the key that backgrounds a session and opens agent view, could run a second time unseen. A prompt typed while `SessionStart` hooks were still running was lost: it was neither sent nor kept in prompt history. Agent view is in research preview.